**Q: Linux SSH host with a time limit set. Will a long Claude task get to finish past it?**

No. In a Claude Desktop SSH remote session, the Claude Code engine runs on the host, and on a Linux host with a time limit the engine ends when it reaches that limit. A running turn, which is Claude's work until it finishes responding, can be lost at that point.

Normally the engine finishes its current turn, or stops at a permission prompt, even after Claude Desktop disconnects. A Linux host with a time limit is one of the kinds of host where a turn can end early instead, so keep the limit in mind before leaving a long task unattended.